Priya maintains a small open-source charting library and is writing her first automated pull request review with Claude Code Action, the GitHub action from the `anthropics/claude-code-action` repository. She has her review instructions ready but wonders how to tell Claude which repository and which pull request it is working on.

The action's solutions guide, `docs/solutions.md`, advises always including GitHub context at the top of the `prompt` input. Two lines carry it, filled in by GitHub Actions expressions, and her own instructions follow them:

```yaml
prompt: |
  REPO: ${{ github.repository }}
  PR NUMBER: ${{ github.event.pull_request.number }}
  [Your specific instructions]
```

Priya keeps the `REPO` and `PR NUMBER` lines as written and replaces the bracketed placeholder with her list of things to check, such as code quality and potential bugs.